Swapping only the model name in a Messages API request can change how hard the model works. A request with no effort value ran at `high` on earlier Sonnet models that support effort, and it runs one level lower, at `medium`, on Claude Sonnet 5.6. Requests that name a level are affected in another way, because the calibration of the levels differs from that of Claude Sonnet 5.5. Either case calls for retesting the value of `output_config.effort`, the setting for token spending, as part of the move to Claude Sonnet 5.6.